If `web_fetch` or `web_search` cannot reach a site in a Claude Managed Agents beta session, and the toolset's `allowed_domains` and `blocked_domains` settings look right, check the environment's networking mode next. Under `limited` networking, the environment's host list governs those two web tools as well. The list is named `allowed_hosts`, and it belongs to the environment rather than to the agent's toolset, so that is where to look for the missing host.